**Page size when listing vaults: 20 by default, 100 at most**

Up to 20 vaults come back on each page when a client lists vaults through the Claude API without choosing a page size. A client that wants larger pages can go as high as 100 vaults and no higher. The setting for this is an optional int32 number in the query string of the beta List Vaults endpoint, `GET /v1/vaults`, and its name is `limit`.

```
GET /v1/vaults?limit=50
```